**Letting an agent launch phased background work**

An agent in Claude Managed Agents (beta) does not have to sit and wait while a large group of agents works through a job. It can author a program that arranges those agents into phases and merges their results, then leave the server to carry it out. Meanwhile the agent may carry on or finish its turn. The program is a workflow, its background execution is a workflow run, and the capability as a whole is named dynamic workflows.